The organization-level setting in Claude Enterprise is a toggle that an Owner or Primary Owner uses to turn a feature on or off for the entire organization. It acts as the main switch, and custom roles are the per-member switches beneath it. A feature disabled at this level can't be granted by any custom role, so it must be enabled before roles can control who gets it.